**Q: What should error messages from my Agent Skill's validation script say?**

They should carry enough information for the agent to correct itself. A validation script checks the agent's work or plan before it proceeds, and the error is what the agent reads when deciding how to fix a problem. A PDF form filling skill might report:

```
Field 'signature_date' not found — available fields: customer_name, order_total, signature_date_signed
```

That message names the field the agent got wrong, states what the problem is, and lists the fields that do exist. From the list, the agent can see `signature_date_signed`, revise its plan and run validation again.